Sofia is new to building with Claude and has a list of prompt-writing tricks she is eager to try on her meeting-notes summarizer. She applied three of them in one evening and cannot tell whether the summaries got better, got worse or merely changed.

The order of learning matters here. Understanding prompt evaluation first, meaning automated testing that gives objective metrics on a prompt, provides the foundation for measuring improvements when prompt engineering techniques are applied. Prompt engineering is the set of best practices for writing prompts, including multishot prompting and structuring with XML tags. Sofia should first get a reliable measure of her prompt's effectiveness by scoring it in an evaluation pipeline. After that, she can experiment with different approaches, compare the versions by their scores and know definitively which ones work better for her summarizer.